**How does Claude for Life Sciences reach outside databases? Do I have to write queries myself?**

You ask in natural language. Claude for Life Sciences links Claude directly to platforms and databases in two ways: through Model Context Protocol (MCP) connectors and through desktop extensions. Once a source is connected, you can put your question in ordinary words, and Claude's response comes with source citations so you can see where the information came from. PubMed and ChEMBL are examples of connectors. 10x Genomics and ToolUniverse are available as Desktop Extensions, which you use in the Claude Desktop App.